**Briefing: rate limits and members of a Claude API workspace**

In the Claude API, each workspace is addressed by its `workspace_id` under `/v1/organizations/workspaces/{workspace_id}`. Two groups of endpoints beneath that path deal with the workspace's rate limits and with its members.

*Rate limits.* There are two operations. List Workspace Rate Limits returns a workspace's rate limits. Set Workspace Rate Limits works on one rate-limit group in the workspace, with a `rate_limit_id` in the path, and it can either set overrides for that group or clear them.

```
GET  /v1/organizations/workspaces/{workspace_id}/rate_limits
POST /v1/organizations/workspaces/{workspace_id}/rate_limits/{rate_limit_id}
```

*Members.* There are five operations spread over two paths. The shorter path, ending in `/members`, takes `GET` for List Workspace Members and `POST` for Create Workspace Member. The longer path adds a `user_id` and handles a single member: `GET` is Get Workspace Member, `POST` is Update Workspace Member, and `DELETE` is Delete Workspace Member.

```
GET    /v1/organizations/workspaces/{workspace_id}/members
POST   /v1/organizations/workspaces/{workspace_id}/members
GET    /v1/organizations/workspaces/{workspace_id}/members/{user_id}
POST   /v1/organizations/workspaces/{workspace_id}/members/{user_id}
DELETE /v1/organizations/workspaces/{workspace_id}/members/{user_id}
```

`POST` does different work depending on the path. On `/members` it creates a member, on `/members/{user_id}` it updates one, and on `/rate_limits/{rate_limit_id}` it sets or clears overrides. Removing a member uses `DELETE`, whereas clearing a rate-limit override goes through the same `POST` endpoint that sets one.